Turning Claude, or a different AI assistant, into an ongoing study buddy takes roughly 15-30 minutes. The student tells the assistant that the goal is help with learning rather than finished assignments, and supplies the lesson 1 and lesson 2 video transcripts so it understands AI Fluency and the approach being taken. The setup can continue the Lesson 1 conversation or begin a new one, and a new one also needs the student's learning context document. These steps open the learning partner exercise in AI Fluency for Students on Claude Academy.